Picking an arbitrary cut point for a summary can put two messages of the same role on either side of the cut, and the Claude API would merge that pair. A `role: "system"` message right after the cut would be merged too. Neither may be the first message retained after the summarized span, and nothing may be skipped between the span and what is retained. Meeting both conditions is why on-demand compaction (beta `compact-2026-09-04`) has the application summarize exactly the `messages` of a request it already sent.